A developer preparing to tune a Claude-powered warehouse inventory assistant stares at a long sample config and wonders how much he has to fill in. He also misreads a `best` round of 0 as "nothing recorded."

For the `/claude-api hillclimb` loop, which improves an app round by round against a fixed eval, the state file `_state.json` asks for little. Everything is optional except the split ids, `train_ids` and `test_ids`, which list the cases in each half of the data split. `metrics` and `perf_fields` are there to override what the report infers from the data. `best.round` is 0-indexed, and 0 means the baseline.

```json
{ "best": {"round": 1, "test_score": 0.70},
  "train_ids": ["case_01"], "test_ids": ["case_02"] }
```

Here the best result came from round 1. A 0 would mean that the baseline is still the best.